New users of a plugin may not know what to do first, and may not know what the plugin is able to do. Anthropic's legal-builder-hub plugin calls these the cold-start problem and the value-prop problem, and addresses both with one question asked once the practice profile is saved: "Want to see what I can help with?" A yes brings up a tailored list of the plugin's concrete abilities. Users who already stated a concrete first task while being interviewed are not asked. The rule comes from the `cold-start-interview` skill in anthropics/claude-for-legal.